Fatima wrote a gardening assistant in TypeScript on the Claude API. Her hand-written loop runs one function, today's weather, whenever Claude asks for it. Users now want the coming days too, and she assumes she must copy the whole loop for a second function.

The loop stays unchanged. For multiple tools, which are functions Claude can request, her code dispatches on the tool name with a function containing a `switch` statement:

```typescript
const getWeather = (city) => `${city} today: 34F, snow flurries`;
const getForecast = (city) => `${city}, next three days: 38F, 45F, and 52F, sunny`;

function runTool(name, input) {
  switch (name) {
    case "get_weather":
      return getWeather(input.city);
    case "get_forecast":
      return getForecast(input.city);
  }
}
```

The two lookups are hardcoded here, and a real app would call a weather service. The loop calls `runTool(block.name, block.input)` for each `tool_use` block, the block in which Claude names a tool and its input. Adding another tool takes two edits: a definition in the request's `tools` array and a case in the switch.